Covering every listed executor short of Claude Fable 5.2 and Claude Mythos 5.2 does not require a 5.2 advisor. Under the beta advisor tool on the Claude API, an executor is the model doing the work, and it consults an advisor model named in the tool definition. Two advisors are accepted everywhere except by those two 5.2 executors, from Claude Haiku 4.5 up through Claude Opus 5.6 and the 5.1 Fable and Mythos models. Their IDs are `claude-fable-5-1` (Claude Fable 5.1) and `claude-mythos-5-1` (Claude Mythos 5.1).